# Questions and answers: how the Claude Agent SDK cookbook describes Claude Code

These answers report the claims of the README for the Claude Agent SDK recipes in anthropics/claude-cookbooks.

**How does the README rank Claude Code?**
It says that Claude Code has emerged as one of Anthropic's most successful products.

**Is that success credited to coding ability?**
Only in part. The README says the success is not just a matter of state-of-the-art ("SOTA") coding capabilities. It places the true breakthrough in something more fundamental: "Claude is exceptionally good at agentic work".

**Which abilities does it have in mind?**
Beyond code understanding, it lists five things that make Claude Code special:

1. Breaking complex tasks into manageable steps autonomously.
2. Using tools effectively, and deciding which tools to use and when.
3. Maintaining context and memory across long-running tasks.
4. Recovering gracefully from errors and adapting the approach when needed.
5. Knowing when to ask for clarification and when to proceed with reasonable assumptions.

**What does "bare metal" harness mean here?**
According to the README, those five capabilities have made Claude Code the closest thing to a "bare metal" harness for Claude's raw agentic power. It explains the phrase as "a minimal yet complete and sophisticated interface that lets the model's capabilities shine with the least possible overhead."

**Do readers need to know Claude Code first?**
The recipes assume some level of familiarity with it. They are aimed ideally at people who already use Claude Code for coding and want to apply its agentic power to tasks beyond software engineering.